**Three places `truncated` turns up as `true`**

`truncated` is a flag on content blocks in Compliance API local session transcripts (Claude Enterprise). Among the cases that set it to `true`:

- A byte cap shortened a tool block. The cut falls on a character boundary, and a suffix such as `…[truncated; pass tool_result_max_bytes=-1 for the server max]` is appended.
- A `text` block reached its fixed limit of about 1 MiB, which no parameter can raise.
- The block is the bracketed explanation that begins a marker message (generated by the endpoint) or a client-asserted message (unverified history supplied by the client).